**Q: I point Claude Code at a third-party model through my own `ANTHROPIC_BASE_URL`. What co-author line ends up on the commits?**

From Claude Code 2.1.251, the default commit trailer in that situation is:

```
Co-Authored-By: Claude Code
```

The condition is that the active model isn't a recognized Claude model, and third-party models behind a custom `ANTHROPIC_BASE_URL` are an example of that case. The trailer, which is the line added at the end of a commit message, names the tool, Claude Code. The change in 2.1.251 affects the default trailer and applies when the active model is unrecognized.